**Q: I ticked a box about health information when I enabled Enterprise Frontier Safeguards for our first workspace. Now I'm doing a second one and it's back. Did my answer not save?**

The repeat is intended. On Claude Models on Google Cloud (Anthropic managed), some organizations that already have access to Enterprise Frontier Safeguards (EFS, in beta) face this additional step. It applies when the organization holds two things together: a Legacy Zero Data Retention (ZDR) arrangement and a Business Associate Agreement (BAA) with Anthropic. For such an organization, the Claude Console presents a required checkbox about protected health information (PHI) every time EFS is turned on for a workspace. EFS isn't covered by your BAA, so PHI must not be sent to a workspace that uses it.